**The Check your email page**

**Check your email** is the page that the Claude for Government web portal shows after a request for an emailed sign-in link, the single-use link that Primary Owners and tenant administrators use in place of single sign-on. The page appears whether or not a link is sent. Before the tenant has a verified email domain, only tenant administrators can receive a link. After it has one, the request must use an address on one of the tenant's verified domains.